**Students think the homework helper froze**

Support emails start arriving at a math tutoring site: after a student submits a hard problem, the screen sits empty for a while, and then text appears. The site uses a live display of Claude's summarized reasoning as its only sign of activity, and it recently moved to Claude Sonnet 5.6.

The release notes of December 21, 2026 described this timing. On Claude Opus 5.6 and Claude Sonnet 5.6, thinking summaries arrive after the reasoning ends. An app that shows those summaries live needs to add another progress indicator for these two models.

The site can show its own spinner or "working" message. Another option is thinking titles, launched in beta the same day on Claude 4 and later models. These short status lines replace the summary when a streaming request sets `thinking.display` to `"titles"` with the `thinking-display-titles-2026-12-01` beta header.